An escape-room company runs two agents on its own server: a hint-giver on `claude-haiku-4-5-20251001` and a puzzle designer on `claude-opus-5-6`. The developer wants both to keep notes across sessions and wonders whether either model has to change.

Neither does. Memory stores in self-hosted sandboxes for Claude Managed Agents (beta on the Claude API, header `managed-agents-2026-04-01`) give sessions lasting memories that the company's own worker process downloads and syncs. The supported models are:

* **Fable:** `claude-fable-5-2`, `claude-fable-5-1`, `claude-fable-5`
* **Mythos:** `claude-mythos-5-2`, `claude-mythos-5-1`, `claude-mythos-5`, `claude-mythos-preview`
* **Opus:** `claude-opus-5-6`, `claude-opus-5-5`, `claude-opus-5`, `claude-opus-4-8`, `claude-opus-4-7`, `claude-opus-4-6`, `claude-opus-4-5-20251101`
* **Sonnet:** `claude-sonnet-5-6`, `claude-sonnet-5-5`, `claude-sonnet-5`, `claude-sonnet-4-6`
* **Haiku:** `claude-haiku-5-5`, `claude-haiku-4-5-20251001`

Both of her model IDs appear among these twenty, so she can list the stores in `resources` when she creates each session and leave the models as they are.